Two engineers at a pet insurance company disagree about their ticket sorter, which calls `claude-haiku-5-5` through the Claude API's Python SDK. One thinks the new prompt is ready. The other wants another week of edits. Their evaluation script already reports whether each predicted intent (the category of request) matched the known answer, along with the tokens each call used.

Those values measure accuracy and cost per classification, but they cannot settle the argument alone. A proper evaluation of a Claude ticket-routing prompt also needs clearly established thresholds and benchmarks that define a good result.

The engineers should agree on a target for each metric, run their test cases, and compare the results with the targets. Thresholds let them tell at scale, and impartially, which method is best for them and what changes the prompt needs to fit their requirements.